**`tunnels.certificates.create` and `tunnels.certificates.list` (Anthropic TypeScript SDK, beta)**

`client.beta.tunnels.certificates.create` sends POST /v1/tunnels/{tunnel_id}/certificates and returns a `BetaTunnelCertificate`. `client.beta.tunnels.certificates.list` sends GET to that same path and returns a `BetaTunnelCertificatesPageCursor`. These two beta methods act on the certificates of one tunnel, and the first argument of each is the tunnel ID, followed by a request parameters object shown as `{ ...params }`.

```ts
client.beta.tunnels.certificates.create(tunnelID, { ...params }) // -> BetaTunnelCertificate
client.beta.tunnels.certificates.list(tunnelID, { ...params }) // -> BetaTunnelCertificatesPageCursor
```